**I've reviewed a few sandboxes, and my worry with srt on Linux is the unfiltered helper processes. Could a sandboxed command attach to one with ptrace and get around seccomp on a host with a loose `ptrace_scope`?**

Anthropic Sandbox Runtime (srt) addresses this with PID namespace isolation. The user command runs in a nested PID namespace, so it cannot see or address any process that runs without the seccomp syscall filter. Those processes are bwrap's (bubblewrap's) init, the shell wrapper and the socat network bridging helpers. Because the unfiltered helpers are not reachable via `ptrace` or `/proc/N/mem`, the seccomp boundary stays intact regardless of the value of `kernel.yama.ptrace_scope`.